`plugin_id_hash` and `plugin.name` appear on Claude Code's OpenTelemetry event `claude_code.mcp_server_connection` when `is_plugin` is `true`, meaning that a plugin provides the MCP server. `plugin_id_hash` is a stable hash of the plugin name and marketplace, which lets you group events by plugin without exposing the name. `plugin.name` is the literal string `"third-party"` for third-party plugins unless `OTEL_LOG_TOOL_DETAILS=1`, while plugins from official Anthropic marketplaces and the built-in bundle are identified by name. Both attributes go to your own monitoring backend and are not sent to Anthropic.